Two extensions at a wildlife nonprofit both display `not_available`. One can be added for Claude in the volunteers' Slack channel, and the other gets rejected. The developer can't see the difference.

What matters is whether someone chose the value. In the Claude Tag API (beta, Claude Enterprise only), Update Bundle Plugins adds plugins to a Bundle, the configuration attached to Slack channels or workspaces. A plugin showing `not_available` simply because nobody picked a setting can be added. These installation settings do block it, with `400` and `plugin_not_available`:

* An administrator set the plugin itself to `not_available`.
* A group of members has its own installation setting for the plugin.
* The plugin lacks an organization-wide setting, and an administrator set its marketplace's default to `not_available`.

Check those three for the rejected plugin. Clearing such settings can make it available to more members.